A public library's reading-program site lets an agent build a printable summer booklist. The developer has the ID of the finished document and requests `GET /v1/files/{id}`, but what comes back describes the file, and the booklist itself is nowhere in it.

That path is the metadata operation of the Files API on Claude Platform. The contents have their own operation, Download, at `GET /v1/files/{id}/content`. This is the call for retrieving an artifact that a Claude Managed Agents agent saved in `/mnt/session/outputs/`. In the beta SDK, TypeScript syntax, it returns a `Response`:

```ts
const response = await client.beta.files.download(id);
```

The site reads the booklist from that `Response` and serves it to patrons. To discover which files a session wrote in the first place, it can call `client.beta.files.list({ scope_id, betas: ["managed-agents-2026-04-01"] })`, where `scope_id` restricts the list to that session's outputs.